**We're moving a Claude Managed Agents project over to Amazon Bedrock. I assume the file handling carries over unchanged: upload with the Files API, then mount the ID?**

That assumption doesn't hold on Bedrock. Claude Managed Agents sessions on Amazon Bedrock get files without using the Files API. The standard pattern, where you upload a file with the Files API and then mount it in the session's sandbox by its `file_id`, is therefore not how files reach a Bedrock session, and that part of your code needs revisiting during the move.

File support itself does exist there: Amazon Bedrock is one of the platforms on which it is listed as beta. The guide titled "Claude Managed Agents for Amazon Bedrock" explains how sessions get files on that platform.